**Worked Example: A Solo Researcher Sets Up Defense Access**

Priya works alone and receives a grant under Anthropic's Cyber Verification Program. The grant is for Defense Access, since individuals are eligible for that level only.

**On the day access is granted,** she confirms how she signs in. The Anthropic account holding the grant may be entered only through Google or an equivalent identity provider, and it must have multi-factor authentication enabled from that date. Her authenticator-app codes count as MFA for now, but they do not qualify as phishing-resistant. She registers a security key ahead of the Cutoff Date of December 15, 2026, by which the account must use a security key, passkey, or smartcard/PIV and she must not use email magic-link sign-in.

**For her scripts,** she creates one API key, the most she is permitted before the Cutoff Date. She stores it in her password manager (a local secrets store would also do), never shares it or places it in source code, and replaces it at least every 7 days. Anthropic may cap the key's lifetime at 7 days and may disable API keys from the Cutoff Date.

**By December 15, 2026,** she stops using the key, because static or long-lived credentials are then no longer allowed. Claude Code, Claude Console, and claude.ai authenticate through OAuth. Programmatic access for her workloads, where offered, must use Workload Identity Federation.

**When a friend asks to borrow her session,** she declines. She is the only person who may use the access, and shared sign-ins, shared sessions, and extensions or proxy tools that expose the session to others are not permitted.

All traffic under her grant is retained and monitored, and zero data retention is not available to her.